**I'm used to checking Bedrock's region list before deploying anything with Claude. Do I consult the same list for Claude Platform on AWS?**

No, that list describes Amazon Bedrock. Availability for both Bedrock integrations, `bedrock-mantle` and `bedrock-runtime`, follows the Amazon Bedrock regions list, while Claude Platform on AWS is available in all AWS commercial regions. Note the word commercial, which sets the scope of that availability.

The region appears in the base URL, `aws-external-anthropic.{region}.api.aws`. Where inference runs is controlled separately: to pin inference to a specific geography on Claude Platform on AWS, set the `inference_geo` parameter on each request.